Lab instruments at Dmitri's research institute run analyses through an MCP server he wrote. Clients learn that an analysis has finished only when they next ask, and he would like the server to speak up the moment something changes.

The MCP Tasks Extension (SEP-2663, created 2026-04-27, Final) covers this. It models long-running `tools/call` work as a task, and servers MAY push status updates as `notifications/tasks` notifications. The params combine the notification params with the `Task` shape:

```typescript
export type TaskStatusNotificationParams = NotificationParams & Task;

export interface TaskStatusNotification extends JSONRPCNotification {
  method: "notifications/tasks";
  params: TaskStatusNotificationParams;
}
```

Pushing is optional and comes in addition to servicing client polls, so Dmitri's server still answers `tasks/get`. Clients start listening by sending `subscriptions/listen` with the task IDs they care about. SEP-2663 is a historical record of the accepted design, and the current MCP specification holds the authoritative requirements.